**Q: We route Claude Code through a gateway with `ANTHROPIC_BASE_URL` and `ANTHROPIC_AUTH_TOKEN`. Fresh background sessions work, but when I wake a stopped one it says `Not logged in`. Why?**

That symptom matches a problem fixed in Claude Code v2.1.211. With that release, waking a stopped background session once again forwarded your shell's gateway `ANTHROPIC_BASE_URL`, so a session authenticated through a gateway `ANTHROPIC_AUTH_TOKEN` resumed on the gateway instead of reporting `Not logged in`.

Two conditions applied. You had to wake the session, by attaching or replying, from the directory it runs in. The forwarding also followed the same conditions as a fresh dispatch, meaning a newly started background session. Background sessions are managed in agent view (`claude agents`), which is in research preview.